The thinking feature of the Claude API varies by model in several ways. Its configuration differs from one model to another, and so does the answer to whether a model can run without thinking, which the Models API can be used to check. Models also differ in whether they write progress updates. Thinking has display options as well, each to be read alongside its beta headers and streaming behavior. The page `https://platform.claude.com/docs/en/build-with-claude/thinking.md` covers all of this and explains how thinking relates to effort.